To cut token use, Olu keeps telling his hotel chain's guest-request agent to write shorter replies. The totals barely move.

The Claude Cookbook compaction tutorial (November 24, 2025) suggests checking the input side first. In its no-compaction baseline, an agent on `claude-sonnet-4-6` processed 5 tickets with the Anthropic Python SDK's beta tool runner, which loops through tool calls. Each turn's output was only 56 to 372 tokens, while each turn's input ranged from 1,537 to 9,475 tokens. Input made up almost all usage: 204,416 of 208,838 tokens. The whole conversation history, earlier tool results included, is sent on each tool use.

Olu can compare `message.usage.input_tokens` with `message.usage.output_tokens` per turn. If input dominates, `compaction_control` (the tutorial requires SDK 0.74.1 or later) replaces the history with a summary once a token threshold is exceeded. For Opus 4.6, server-side compaction is recommended.